**We install the Claude software on our SSH hosts by hand. What had to be on them for the mid-December 2026 Claude Desktop update?**

Two things. Claude Desktop v19.28495.1, released on 2026-12-15, bundled Claude Code 2.1.347, and it required SSH hosts to have both Claude Code 2.1.347 and the SSH helper version that begins with 1934eedc486e. The full helper version is 1934eedc486ef01a6a0c1b5c217f4216a95a0b88.

Order mattered. Administrators who install these components on SSH hosts themselves, or who serve them from their own mirror, had to add both before computers updated to v19.28495.1. Until both were in place, an updated computer might not start SSH sessions on those hosts or reach the sessions there.